Before a rollout to two hundred insurance adjusters, a training coordinator named Luis drafts an email: "When the desktop Claude app asks you to approve the new settings, click yes." He sends it to the administrator for a check, and she strikes the sentence.

Their company sets up Claude Desktop on third-party (3P) from the Enterprise Admin Console, where administrators edit the configuration in a browser under **Organization settings** on claude.ai. A value set in the console needs no approval from the user, so the adjusters have nothing to accept for it to apply. What Luis's email should cover is signing in: each adjuster signs in with a work account, and the app downloads the settings that apply to that person from `api.anthropic.com` at every launch.